**I'm on Windows and pasted my server's path straight from File Explorer into the command for the TypeScript MCP tutorial client. Is that format OK?**

Adjust the separators first. With the TypeScript client from the Model Context Protocol (MCP) "Build an MCP client" tutorial, Windows users should write the server path with forward slashes or with escaped backslashes, meaning each backslash is doubled. Either format works:

```bash
node build/index.js node C:/projects/weather/build/index.js
node build/index.js node C:\\projects\\weather\\build\\index.js
```

Both lines run the client and tell it to start the same Node.js server. If your pasted path has single backslashes, replace each with `/` or double it before running the command.